**The minimal picker scaffold in `build-mcp-app`**

The minimal picker scaffold in the `build-mcp-app` skill (`mcp-server-dev` plugin) is a starter MCP app, meaning an MCP server that also serves an interactive in-chat widget. It has two files. `src/server.ts` holds the server, which registers the tool with `registerAppTool` and the `ui://` HTML resource with `registerAppResource`. `widgets/picker.html` holds the widget. Four packages are installed with one command:

```bash
npm install @modelcontextprotocol/sdk @modelcontextprotocol/ext-apps zod express
```